**Covering many Slack channels with one Claude Tag setup**

Several Slack channels that share a kind of work can all use the same connectors, repositories, allowed domains, plugins, and instructions in Claude Tag. When those channels have names that match a pattern, an Owner can cover all of them through that pattern. The reusable unit behind this is the bundle, since a single bundle can apply in many places.